A pull request review bot is asked to look over a 300-line billing module. Its developer, who allows up to 200 parallel jobs, wants to prevent a plan that assigns one agent to every few lines.

Anthropic's orchestration mode example for the Claude API includes granularity guidance in the description of its custom `Workflow` tool, which runs subtasks as parallel agents. In Python:

```python
"Granularity: scope each subtask to a distinct concern, component, or question rather "
"than per line or per file section. Scale the count to what the user asked for: a "
"focused review of a module of a few hundred lines rarely needs more than about ten "
"subtasks; a broad audit of a large codebase can justify more.\n\n"
```

Under that guidance, the billing module might be divided into concerns such as rounding, error handling and test coverage, with around ten subtasks or fewer. A request to audit the whole large codebase can warrant a bigger count.